**A starting point for objective evaluation, with a caveat**

Objective evaluation of a prompt can begin with an imperfect scoring method that gets refined through iteration. Having another AI model score the outputs fills that role, with the caveat that its judgments can be somewhat capricious and that better guidance might help it. This is how Claude Academy's course on Claude with Google Cloud's Vertex AI characterizes the model grader: a first basis for measuring prompt quality that is meant to be improved.